Can a client still inspect the guidance an advisor model gave after the executor moves from Claude Opus 4.8 to Claude Fable 5.2? It can't. Under the beta advisor tool, where an executor model consults an advisor model, a Claude Opus 4.8 executor could use a plaintext advisor such as Claude Opus 4.8. Choosing a different advisor doesn't restore that, because a Claude Fable 5.2 executor takes only Claude Fable 5.2 or Claude Mythos 5.2, and each encrypts its advice. Remove any code that reads the advice text, which now arrives as an `advisor_redacted_result` block.